**`~/.claude/remote/` on the SSH host**

`~/.claude/remote/`, in the SSH user's home directory on the host, is where Claude Desktop on third-party (3P) places a remote server and the Claude Code engine for an SSH remote session (Claude Desktop 1.40609.0 or later). Deployment follows the connection step. Claude Desktop first reaches the chosen host with the device's OpenSSH client or its own built-in SSH client, applying the host's entry from the device's `~/.ssh/config`. If the host requests a password or a one-time code, the prompt appears in the app.